`io.modelcontextprotocol/serverInfo` is an optional `_meta` key on Model Context Protocol (MCP) results in version 2026-07-28, defined on `ResultMetaObject` and inherited by `SubscriptionsListenResultMetaObject`. It identifies the server software that produced the response. Its value follows the `Implementation` schema, in which `name` and `version` are required and the other fields are optional. Servers SHOULD include the key on every response unless they are specifically configured not to. The value is self-reported, and the protocol does not verify it.